`cc-plugin-plan` is a mod built into Claude Code, meaning a plugin that supplies one of Claude Code's own features. It takes over the `/plan` command and shows Claude's plan in a sidebar where you can comment on it. It is on only in some terminal sessions in fullscreen mode. Disable it in `/plugin` to use plan mode instead.